**Q: Minimum fields for a PDF block, Claude on Bedrock?**

Three: `"format"`, `"name"`, and `"source"`. All of them are required in the `"document"` object, which is the content block that carries a PDF in a message to Claude on Amazon Bedrock. A Python example, where `file_bytes` is the PDF read as binary data:

```python
{"document": {"format": "pdf", "name": "earth", "source": {"bytes": file_bytes}}}
```

The `"format"` field is set to `"pdf"`. The `"name"` field is the filename without its extension, so `earth.pdf` becomes `"earth"`. The `"source"` field contains the file's bytes under a `"bytes"` key. Supplying the bytes alone isn't enough, since the format and the name must be present as well.